Claude Sonnet 5 (`claude-sonnet-5`) as a starting point brings three large changes when Messages API code moves to Claude Sonnet 5.6. Thinking can't be disabled on the newer model. Forced tool use, meaning a tool choice of `any` or `tool`, returns errors. Edits to earlier turns return errors too. In addition, the default effort, which controls how much the model thinks, falls from `high` to `medium`. Input and output prices are identical on both models.